Someone asks Felix, an IT administrator, which workspaces a certain federated access rule for Claude covers and who last changed it. He starts searching old email threads for an answer.

List Federation Rules in the Claude API (`GET /v1/organizations/federation_rules`) is the better place to look. In its example response, a rule has three workspace fields: `applies_to_all_workspaces` (a boolean), `workspace_id` and `workspace_ids` (an array of strings). It also has six audit fields that pair a timestamp with an actor: `created_at` and `created_by_actor_id`, `updated_at` and `updated_by_actor_id`, and `archived_at` and `archived_by_actor_id`.

Felix finds the rule in `data`, reads the workspace fields, and reports `updated_at` with `updated_by_actor_id`. To look at an archived rule he adds `include_archived=true`, since archived rules are excluded by default. His credential is an `org:admin` OAuth access token, as Admin API keys are not accepted.